Stream-only stops are two cases in which server-side fallback, the Claude API beta that retries refusals on another model, makes no further attempt for requests using structured outputs or strict tool use. They apply when the requested model or a fallback model is later than Claude 5.5. The first is a refusal that cuts off a strict tool call. The second is a request with a JSON output format whose stream has already delivered text. Either way, the refusal itself is what you receive.